**Q: I use matter-workspace in Claude for Legal's commercial plugin. I figure the corporate and employment plugins have the same thing?**

They do. The commercial-legal, corporate-legal and employment-legal plugins in Anthropic's Claude for Legal repository each include a matter-workspace command, backed by a skill of the same name, that manages matter workspaces at the practice level. Only the plugin prefix changes from one to the next:

```
/commercial-legal:matter-workspace
/corporate-legal:matter-workspace
/employment-legal:matter-workspace
```

All three carry the same description, "Manage matter workspaces (practice-level)". The ai-governance-legal and ip-legal plugins list a matter-workspace command with that description as well.